The `usage` object in each Claude Messages API response reports `input_tokens` and `output_tokens`, and it shows billed input rising over a tool loop. The request after a tool call is billed for the tool, the question, the call and the result. In the `get_weather` example on `claude-opus-5-6`, the first and second responses report:

```json
"usage": { "input_tokens": 610, "output_tokens": 74 }
```

```json
"usage": { "input_tokens": 720, "output_tokens": 41 }
```